**Q: Let me check that I understand the optional step in Part 4 of "Ship Your First Managed Agent". I can add an executive summary to the postmortem PDF without anyone editing layout code, right?**

Right. In Anthropic's workshop, the optional step is one more prompt for Claude Code:

```
make the postmortem open with a one-page exec summary
```

To test it, start a new session in the dashboard and ask for the postmortem PDF again. Nobody touches layout code, because the agent writes its own code to build the PDF and rewrites that code itself. The requirements live in the `postmortem-report` skill, a folder of instructions saying what a postmortem must contain, and editing that folder publishes a new version of the skill.